The forced `tool_choice` types in the Claude API, `tool` (a named tool) and `any` (a tool Claude picks), return a 400 error on these models, whatever the thinking settings:

- Claude Fable 5.2 and Claude Fable 5.1
- Claude Mythos 5.2 and Claude Mythos 5.1
- Claude Opus 5.6 and Claude Opus 5.5
- Claude Sonnet 5.6 and Claude Sonnet 5.5

Requests to them need an alternative to forced tool use. Other models, Claude Opus 5 among them, accept both types.